Tax lots in a Public investment portfolio are covered inside Claude by three tools: `get_tax_lots_for_symbol`, `get_tax_lots_csv` and the unsuffixed `get_tax_lots`. The trio accounts for three of the 24 tools listed for Public Holdings, a connector in the plugins section of the Claude marketplace that lets users check their holdings from Claude.